A score can rise on eval cases simply because those exact cases were studied and patched. In hill-climbing on an eval with the claude-api skill, this follows from the design: the analyzer proposes each change to the Claude app after reading transcripts, and it repairs what it has read. Gains on those cases reflect overfitting when reported as the result, so the headline number has to be measured on cases kept away from the analyzer. The mechanism for this is a split of the prompt set, by default into train and test.